Shortly after launching Claude Code in his terminal, a backend developer sees a line appear that he didn't trigger: `Plugins changed. Run /reload-plugins to activate.` He installed nothing, so he suspects a misconfiguration.

The message comes from plugin sync. At each start, Claude Code v2.1.273 or later syncs the plugins turned on for your claude.ai account, which load as `<name>@synced`. This runs in the background, so it may complete when the session is already open. If it adds or removes a synced plugin in an interactive session, that notice can show up.

He has two valid choices. To load the change immediately, he types this in the session:

```
/reload-plugins
```

Otherwise he can ignore the notice, and the change is picked up the next time he starts Claude Code.